**My team lead wants a pre-deployment review of the Kubernetes resources for our Claude Enterprise MCP tunnel. What do I generate, and what do we look for?**

Render the chart to a file. From the directory that holds `values.yaml`, run this with the chart version and digest you verified:

```bash
helm template mcp-tunnel \
  oci://us-docker.pkg.dev/anthropic-public-registry/charts/tunnel:<chart-version>@<chart-digest> \
  -n mcp-tunnel \
  -f values.yaml > rendered.yaml
```

Read through `rendered.yaml` and check each `image` entry: every one should carry a digest that you verified. One exception applies if your network has a forward proxy and you built an image on top of a verified one for it. That image shows your own digest.